Lukka Prediction Markets Data MCP attaches four pieces of information to each prediction market venue that it covers. Every venue carries its Lukka VASP identifier, its classification, its jurisdiction and its quality grade. The venues in this Claude marketplace connector include Kalshi and Polymarket.